Two teammates at a design agency disagree during code review. One copied a Zoom chat request path out of a sample workflow in the plugin they use; the other thinks the path should come from somewhere else.

The Team Chat reference file in the Zoom plugin, `skills/rest-api/references/team-chat.md` in anthropics/knowledge-work-plugins, sides with the second teammate. It says the file itself is meant for endpoint discovery and inventory, which means finding out which endpoints exist and what their paths are. The `../examples/` directory has a different job: it holds orchestration patterns and is not the canonical source of path names.

The reference's paths are generated from the official Zoom API Hub `paths` object. The teammates can keep the sample for its orchestration pattern and check each path against the tables in `team-chat.md`.